Writing an onboarding wiki for a food-truck locator app, a developer summarizes each Claude feature the team uses. On reaching the agent that clones their repository, she wonders whether the GitHub part has a HIPAA status separate from the larger product.

It shares the status of the whole product. Claude Managed Agents is not eligible for HIPAA, and that holds for all Managed Agents sub-features. GitHub access, meaning repositories mounted into a session sandbox and pull requests made through the GitHub MCP server, is one of those sub-features, so her entry reads "not eligible." The applicable endpoints are `/v1/agents`, `/v1/sessions` and `/v1/environments`.

Zero data retention is a separate item with an exception for self-hosted Managed Agents under Legacy ZDR; the HIPAA status carries no such exception. GitHub access is in beta and requires the header `managed-agents-2026-04-01`.